**We're building a bot that handles Claude Enterprise usage requests and messages the employee itself. Will people also get an email from Anthropic? I'd rather not notify them twice.**

They will, unless you turn it off. By default, Anthropic emails the member when their spend limit increase request is approved or denied. In the Claude Enterprise Admin API (public beta, for Enterprise organizations with usage credits enabled), pass `suppress_notification: true` on the call that resolves the request and that email isn't sent. The option works on both endpoints:

```
POST /v1/organizations/spend_limit_increase_requests/{id}/approve
POST /v1/organizations/spend_limit_increase_requests/{id}/deny
```

A setup like yours, where your own system notifies the member, is a typical reason to use it. Both calls require the `write:spend_limits` scope.